**One request in my logs cost far more than its neighbors, right when my code changed to the 1-hour cache. What magnitude is normal?**

A large jump is expected, because the first 1-hour request that adds a turn to a conversation cached at 5 minutes rewrites the whole prompt. Anthropic priced this on October 21, 2026, at list prices, on a prompt just over 100,000 tokens with `max_tokens` at 16:

| Model | Turn that read the cache | First 1-hour request |
| --- | --- | --- |
| Claude Fable 5.1 | $0.026 USD | $2.01 USD |
| Claude Opus 5.5 | $0.020 USD | $0.80 USD |
| Claude Sonnet 5.5 | $0.010 USD | $0.40 USD |
| Claude Haiku 5.5 | $0.005 USD | $0.10 USD |

The Claude Haiku 5.5 figures use its long context prices.